Strong instruction following changes how prompts for Claude Fable 5 are written: most behaviors respond to one brief instruction, with no need to name every behavior individually. Two examples are brevity, where a short instruction works as well as a list of verbose patterns, and checkpoints in long-running workflows, where the cases for pausing do not all have to be spelled out.